**Did Ramp have a direct line to Anthropic when its engineers hit problems with Claude Code?**

Yes, by Ramp's account. Austin Ray, Senior Software Engineer at Ramp, the financial operations platform, called the partnership with the Anthropic team "exceptional" in Anthropic's customer story. He said: "We have direct communication channels where our engineers can flag issues as they arise, and the response has consistently been swift and effective." Ray added that this level of support built tremendous trust in both Claude Code and the relationship with Anthropic, which made it easier for Ramp to confidently expand its use of the tool. The story credits this relationship with further accelerating Claude Code's adoption at Ramp.